**`RTCPeerConnection` and `wakeLock` checks for the Zoom Meeting SDK for Web**

`RTCPeerConnection` and `wakeLock` are the names tested by two feature checks in the browser-support reference of the Zoom plugin for Claude (`anthropics/knowledge-work-plugins`). The WebRTC check passes if `window` has `RTCPeerConnection`, `webkitRTCPeerConnection` or `mozRTCPeerConnection`. The WakeLock check passes if `navigator` contains `wakeLock`; WakeLock is the API that the SDK's Stay Awake feature uses.

```javascript
// Check WebRTC support
const hasWebRTC = !!(window.RTCPeerConnection || 
                     window.webkitRTCPeerConnection || 
                     window.mozRTCPeerConnection);

// Check WakeLock support (Stay Awake)
const hasWakeLock = 'wakeLock' in navigator;
```